# Design note: a report-writing agent on the Claude Agent SDK for Python

**Goal.** A main agent writes weekly reports and delegates fact gathering to a sub-agent, which is a worker with its own instructions and tools.

**Sub-agent.** We describe it with `AgentDefinition` from `claude_agent_sdk`. Its `description` tells the orchestrating agent when to delegate, `prompt` holds its instructions, and `tools` is an allowlist that belongs to this agent. The `model` override is optional, and we use it to select `"haiku"`.

```python
gatherer = AgentDefinition(
    description="Delegate when the report needs facts collected",
    prompt="You collect facts and return them as a short list.",
    tools=["mcp__reports__fetch_figures"],
    model="haiku",
)
```

**Checks around tools.** Hooks are functions that the SDK calls on lifecycle events. Input validation and the blocking of dangerous operations go on `PreToolUse`, since that event fires before a tool runs. Reshaping results and triggering side effects go on `PostToolUse`, which fires after a tool returns.

**Per-message context.** A `UserPromptSubmit` hook supplies the reporting period. The text under `additionalContext` is injected into the model's context when the hook returns this value:

```python
{
    "hookSpecificOutput": {
        "hookEventName": "UserPromptSubmit",
        "additionalContext": "Reporting period: this week.",
    }
}
```

**Assembly.** One `ClaudeAgentOptions` object holds the whole configuration. Here `reports_server` is our MCP server of custom tools, and each matcher is a `HookMatcher` wrapping one of the hooks described above.

```python
options = ClaudeAgentOptions(
    model="claude-sonnet-4-6",
    system_prompt="You write weekly reports.",
    mcp_servers={"reports": reports_server},
    allowed_tools=["mcp__reports__fetch_figures", "Task"],
    agents={"gatherer": gatherer},
    hooks={
        "UserPromptSubmit": [period_matcher],
        "PreToolUse": [check_matcher],
        "PostToolUse": [reshape_matcher],
    },
)
```

The same object also has a `permission_mode` field, with `"bypassPermissions"` as one example value. This design leaves it unset for now.